Marco, an endpoint engineer at a university, opens several of the Claude Code device-management templates side by side. He expected each to show a different policy, but they all seem to configure one thing, and he needs a richer setup.

That sameness is by design. Every template in the `examples/mdm` directory of the anthropics/claude-code repository encodes the same minimal example setting:

```
permissions.disableBypassPermissionsMode
```

The files differ in how they deliver it (a plain JSON file, a macOS plist or profile, a PowerShell script, or Group Policy files), while the setting stays constant. For more complete example configurations, Marco looks in the sibling `../settings` directory of the repository. The Claude Code settings reference lists the full set of keys he can use. Since the templates are community-maintained and may be unsupported or incorrect, he checks whatever he builds from them.